**My ad's voiceover is in Turkish. I assume I have to tell QuickDesign's subtitle command the language myself?**

You do. `quickdesign video subtitle` defaults to English (`en`), so `--language` must be specified for non-English content. It accepts any 2-letter or 3-letter ISO language code, and Turkish is `tr`:

```bash
quickdesign video subtitle ./final.mp4 \
  --style minimal \
  --language tr \
  -o ./final-tr-subbed.mp4 --wait
```

Duration depends on where the video lives. For a local file such as `./final.mp4`, it is detected automatically with `ffprobe`. For a remote URL, the quickdesign skill in anthropics/claude-plugins-community says to pass `--duration-seconds <n>` explicitly.